**Connector submission alongside a Claude plugin**

Connector submission is part of publishing a Claude plugin to Anthropic's directory, the catalog at claude.ai/directory where people add plugins and connectors. A developer whose plugin uses an MCP server should submit that server as a connector too. This holds even when the plugin already references the server, so publishing involves submitting both the plugin and the connector.